**The "End Assistance" button**

"End Assistance" is a button given to the customer in the Form Completion Assistant quick start, from the Zoom plugin in Anthropic's knowledge-work-plugins repository. Its click handler checks that `sessionRef`, the stored Zoom Cobrowse SDK session, exists. If so, it calls `end()` on that session and hides the help widget that displayed the PIN for the support agent.

```javascript
document.getElementById("end-session").addEventListener("click", () => {
  if (sessionRef) {
    sessionRef.end();
    document.getElementById("help-widget").style.display = "none";
  }
});
```